Three of the proxy requirements for uploading files to self-hosted Claude Managed Agents are numbers: a 500 MB body allowance, a 50-minute request allowance, and an idle timeout above 10 minutes. The fourth is a switch with no value to size. That switch is buffering, and its correct position is off for `POST /v1/files`, the upload request of the preview Files API. An operator who has raised all three limits but left buffering enabled hasn't finished preparing the proxy for large, slow uploads.